To show or remove another participant's video at the right moment, an application on the Zoom Video SDK for Web needs to hear when that remote video starts and stops. The event that reports it is `peer-video-state-change`. A developer waiting on it for their own camera is listening in the wrong place, because the event-handling guide in the partner-built Zoom plugin (Anthropic's knowledge-work-plugins repository) states that it is for remote video, "Not your own video".

```javascript
client.on('peer-video-state-change', async (payload) => {
  if (payload.action === 'Stop') {
    await stream.detachVideo(payload.userId);
  }
});
```